# Troubleshooting: npm installs of Claude Code on Windows

## The shell can't run `claude` after an npm install or update

**What is happening.** Until the package's postinstall step runs, `bin/claude.exe` is a placeholder script and not a real executable. On macOS and Linux the placeholder prints `Error: claude native binary not installed.`, while PowerShell and CMD report that they can't run the file.

**Check.** Run `npm --version`. A number starting with `12` tells you npm skipped the postinstall step that places the binary, unless your npm config allows it. With any other version, look at other causes, such as `--omit=optional` or `--ignore-scripts`.

**Fix.** One option is to install Claude Code with the native installer and afterwards uninstall the npm package. The problem doesn't recur, because updates no longer go through npm. The other option, for a global install, is to allow the step through npm's `allow-scripts` setting.

## `ENOTEMPTY` when reinstalling over an existing install

**What is happening.** During `npm install -g @anthropic-ai/claude-code@latest`, npm tries to move the old package directory aside and fails. The `npm error path` line gives the directory involved. Earlier interrupted runs may also have left `.claude-code-*` directories next to it.

**Fix.** Remove both in PowerShell:

```powershell
Remove-Item -Recurse -Force "$(npm root -g)/@anthropic-ai/claude-code", "$(npm root -g)/@anthropic-ai/.claude-code-*"
```

This command assumes the failing directory is under the folder that `npm root -g` prints. When it is somewhere else, delete the directories that the error names.

**Reinstall.** On npm 12, use one of the two npm 12 fixes above. On other versions, run:

```powershell
npm install -g @anthropic-ai/claude-code@latest
```

**Confirm.** `claude --version` should print a number such as `2.1.211 (Claude Code)`.